**Q: I assume DoorDash isn't throwing out every process for the sake of AI speed, since some steps exist for real reasons. Is that fair?**

That is fair. When Boris Cherny summarized DoorDash's approach as less process, fewer design docs and fewer reviews, co-founder Andy Fang described it as streamlining or reimagining process, for example with designers working directly in prototypes and in the code. He added that some process is there for important reasons, and mentioned that compliance-related things may need to go on. For such cases he suggested putting a question to the team: if the aim is to shrink the timeline by 3x, how can agents be used to automate a lot of the process or make it faster?